Capturing live media from a Zoom meeting does not have to involve an automated client that joins as a participant. An app can instead collect the media data straight from Zoom's infrastructure over a WebSocket-based protocol built on open standards. The partner-built Zoom plugin's `zoom-rtms` skill describes this bot-free approach, which is how Zoom Realtime Media Streams (RTMS) operates.